A lawyer negotiating with a supplier suspects the company has dealt with them before and may already have conceded on the liability cap. She would also like the finished review filed in the contract system without retyping.

The vendor-agreement-review skill in Anthropic's claude-for-legal repository covers both needs, provided a CLM MCP, a connector to the team's contract system, is connected. After the review, the skill tells Claude to do three things.

First, it checks whether the counterparty already has agreements with the company, which may inform negotiating posture. The skill's example is "we already gave them 24-month cap on the last deal." Second, it pulls the workflow template that matches the agreement type. Third, it offers to create the CLM record with the review memo attached and approvers pre-routed. That last step is an offer for her to accept or decline.